An improved skill description has to be written into the skill's SKILL.md frontmatter, because that description field is the primary mechanism determining whether Claude invokes the skill. Once the optimization loop has finished, Claude therefore copies the winning text out of the loop's JSON output, edits the frontmatter, lays the old and new wording before the user and states the scores. The JSON field it copies is `best_description`, and the instruction is "Step 4: Apply the result", which closes description optimization in the skill-creator skill from anthropics/claude-plugins-official.